**The journey of a screenshot in Claude computer use**

A screenshot is how Claude sees a desktop when it uses computer use, the client-side Claude API tool for screen, mouse and keyboard control. Following one image from capture to click shows how the work is divided.

The image originates in the developer's environment. Computer use calls for a sandboxed machine, for instance a container with minimal privileges or a virtual machine dedicated to the job, and the application supplies it. When Claude calls the `screenshot` member of the computer toolset (`computer_toolset_20260801`), application code performs the capture.

Before the image leaves, it has to be the right size. A screenshot must already be within the model's image limits at the moment the application returns it.

It then travels in a `tool_result` block in the next `user` message. That block repeats `"toolset_name": "computer"`, as the result of every toolset call must, and each call receives exactly one result. Pictures are needed for just two members, `screenshot` and `zoom`. A call such as `left_click` or `type` is adequately answered with `OK`.

On Anthropic's side, the screenshot and the action requests are processed in real time. Anthropic does not host the desktop and does not retain the data.

Finally, the image becomes the frame of reference for later actions. Suppose the application returned a full screenshot 1280 pixels wide and 800 high. Claude's coordinates are expressed in that 1280 by 800 space. If Claude calls `zoom` to inspect a small toolbar and then requests a click, the click's coordinates still refer to the full screenshot and not to the zoomed picture. The application carries out that click on its own desktop, as it does with every action Claude requests.